The `AnthropicBedrock` class in the Python SDK creates a client for Claude Managed Agents on Amazon Bedrock (beta) and locates credentials through the default AWS credential chain.

```python
from anthropic import AnthropicBedrock

client = AnthropicBedrock()
```

Prepare the environment first. Supply an IAM role's credentials, point `AWS_REGION` at a region that offers Claude Managed Agents, and unset `AWS_BEARER_TOKEN_BEDROCK` so the client signs requests with the AWS credentials.